**I'm new to Zoom development and just saw `SMART_SUMMARY` in the Meeting SDK for Windows. I'm guessing it leaves you with a written summary of the meeting. Is that right?**

Yes. `SMART_SUMMARY` is the AI Companion feature that produces an AI meeting summary, and what it generates is a summary document. The AI Companion guide in the Zoom plugin for Claude says these summaries capture key points, action items and decisions. In C++ you reach the feature through the current smart summary helper:

```cpp
IMeetingAICompanionController* aiCtrl = meetingService->GetMeetingAICompanionController();
if (!aiCtrl) return;

IMeetingAICompanionSmartSummaryHelper* summaryHelper = 
    aiCtrl->GetMeetingAICompanionSmartSummaryHelper();
if (!summaryHelper) return;
```

The older `GetMeetingSmartSummaryHelper()` getter is marked deprecated.